**Can we encrypt Safety Case responses with our team's separate KMS key?**

*We're about to let reviewers upload responses to our Enterprise Frontier Safeguards S3 bucket. I planned to use a different key for those uploads. What permissions do they need?*

Drop the separate key. In a customer-owned Amazon S3 bucket for Enterprise Frontier Safeguards (EFS, in beta), responses have to be written with the bucket's default encryption, since a response under some other KMS key is unreadable to Anthropic.

For permissions, start from the read access that reviewers have for Transcripts and Safety Cases, then add two grants to their IAM policies: `s3:PutObject` on `review-responses/*`, and `kms:GenerateDataKey` on the bucket's key. The `review-responses/` prefix is where your team's responses belong.